# Glossary: credentials and sign-in methods for the Claude API

Anthropic's advice is to choose a Claude API authentication method by looking at where the code runs. The terms below come up when making that choice.

**Access token.** A credential sent as `Authorization: Bearer <token>`. CLI sign-in and Workload Identity Federation can each provide one for a direct HTTP request. An access token never belongs in the `x-api-key` header.

**Admin API keys and tokens.** The credentials for managing an organization through the Admin API or the Compliance API.

**`ant auth login`.** The command that signs a developer in with the CLI. It is the method for code running on the developer's own computer.

**App Attest.** A method for an iOS or macOS app. It is one of the options for code that runs somewhere other than the developer's own computer, CI, or a server with an identity provider.

**`Authorization` header.** The header that carries `Bearer <token>`, where the token is either an access token or a Developer API key. A direct HTTP request that calls Claude needs it unless `x-api-key` is set.

**Developer API key.** Another option for code that runs outside both the own-computer case and the CI or identity-provider case. It is the one credential that both authentication headers accept.

**Workload Identity Federation.** The method for code that runs in CI (continuous integration) or on a server that has an identity provider.

**`x-api-key` header.** An optional, legacy fallback for `Authorization`. Its value can only be a Developer API key.